**`tools` sits at the front of the prompt prefix**

The `tools` array, which lists the tool definitions in a Claude API request, occupies the very front of the prompt prefix, the leading part of the prompt that prompt caching reuses. Any edit to the array changes that front, so the entire prompt cache is invalidated. Applications therefore normally keep `tools` fixed for the lifetime of a conversation. An edit to an entry also invalidates earlier thinking blocks: sending them back returns a 400 on Claude Opus 5.6, Claude Sonnet 5.6, Claude Fable 5.2 and Claude Mythos 5.2, and possibly on other models that run the check.